**Q: I've written plenty of Claude Code hooks that allow or block things. What decision do I return from WorktreeCreate to approve the worktree?**

None, because WorktreeCreate doesn't follow the standard allow/block decision model. The hook creates the worktree itself, and its success or failure settles the outcome. It must return the path of the directory it created, and Claude Code makes that path the working directory for the isolated session. If the hook fails, or finishes without producing a path, worktree creation fails with an error. Claude Code acts only on the hook's success and the returned path, so `systemMessage` and `continue` in the output are discarded.